Misaki Das manages two Slack workspaces for a publishing house on the Claude Team plan. **Respond in channels** is on, yet Claude ignores mentions in the editorial workspace. Its page in Claude Tag, Claude's Slack integration, shows: "These settings aren't applied while Claude Tag is turned off for this workspace or channel; the org-wide Enable Claude Tag setting doesn't override that. They're saved and will take effect once it's turned back on."

The notice means the workspace was switched off on its own. On a channel's page, it means the channel's workspace was. Flipping **Respond in channels** off and on won't help, because that switch doesn't override the workspace's own setting.

Misaki also shouldn't hunt for a workspace toggle. While a Team organization has the single switch, the admin page offers no control for that workspace setting.